For weeks, an operations lead has waited on a request to automate an order handoff, and meanwhile his team maintains a patched-together spreadsheet. This is the problem Spring.new targets. Anthropic's customer story about the company describes the pattern: marketing needs dashboards, sales wants lead management systems, and operations requires workflow automation. Each request joins the development backlog and competes with dozens of other "urgent" requests, so most teams go without the tools they need or cobble together spreadsheet workarounds. Amitay Gilboa, CEO at Spring.new, put it this way: "Business teams want their tool by end of day, then R&D tells them it takes three months." Spring.new's response is a platform, using Claude on Google Cloud's Vertex AI, where business teams build such internal tools themselves through natural language prompts.